**Q: My company just gave us Claude Code, but I'm not much of a command-line person. Do I have to install it through a terminal?**

You don't. Claude Code is built into Claude Desktop, and getting started there takes about two minutes and three steps:

1. Download Claude Desktop.
2. Sign in with your company account.
3. Open the Code tab.

Once you're in, run `/init` once so that Claude reads your project and writes a `CLAUDE.md` file with your build commands and conventions. Then give it a real task, such as "Walk me through how [module] handles [X]", filled in with names from your repo. The terminal CLI is an alternative for people who prefer it, and it offers the same agent.